**Q: I assumed that an outcome event on an `anthropic_beta_deployment` keeps revising until it passes, unless I set a cap myself. Is that how it works?**

It isn't, because a cap applies even when you set nothing. In the Anthropic Terraform provider, `initial_events.user_define_outcome.max_iterations` is the number of eval→revision cycles before giving up. The default is 3, and the largest permitted value is 20.

A `user_define_outcome` event is one of the initial events sent to a session right after creation. It specifies the task in `description` and the grading approach in `rubric`. To allow the most cycles, set the attribute to its maximum:

```terraform
user_define_outcome = {
  description    = "Compile yesterday's orders into report.md."
  max_iterations = 20
}
```